**403 from the Claude Tag Slack channel setup call. What are the possible codes?**

Set Up Slack Channel (`POST /v1/organizations/claude_tag/slack_channels`), in the beta Claude Tag API, lists four error codes under HTTP status 403:

- `api_key_scope_missing`
- `claude_tag_writes_not_enabled`
- `compliance_configuration_restricted`
- `organization_level_scoped_api_key_required`

The status is identical for all four, so read `error.details.error_code` in the response body to learn which one you received, and log that value together with the status. Match on the exact strings above. The endpoint can also return the Claude API's general HTTP errors, so keep a branch for a failure that carries none of these four codes.